# How to Have Zoom Record the Meeting in the Cloud While a Linux Bot Attends

The Zoom plugin, a partner-built Claude plugin in the anthropics/knowledge-work-plugins repository, includes a guide called Meeting SDK Bot (Linux). Its bots join as visible participants and normally capture raw media. When the requirement is Zoom-managed cloud recording instead, the guide divides the work differently: the Meeting SDK is used only for the bot that joins, and the plugin's API and webhook skills run the recording workflow.

**1. Confirm the output you want.** This route fits when the deliverables are Zoom-hosted MP4, M4A or transcript files. It is not the route for raw PCM audio and YUV video that the bot itself owns.

**2. Create the meeting with cloud recording switched on.** Send a POST to the user's meetings endpoint with a bearer access token, and set `auto_recording` to `cloud` inside `settings`:

```bash
curl -X POST "https://api.zoom.us/v2/users/{userId}/meetings" \
  -H "Authorization: Bearer YOUR_ACCESS_TOKEN" \
  -H "Content-Type: application/json" \
  -d '{
    "topic": "Bot Recorded Meeting",
    "type": 2,
    "start_time": "2026-03-06T18:00:00Z",
    "settings": {
      "auto_recording": "cloud"
    }
  }'
```

**3. Subscribe to the completion event.** The event to listen for is `recording.completed`, and the `zoom-webhooks` skill covers receiving it.

**4. Download the assets.** The `zoom-rest-api` skill covers the recordings APIs. The guide names two endpoints: `GET /meetings/{meetingId}/recordings`, which is addressed by meeting ID, and `GET /users/{userId}/recordings`, which is addressed by user ID.